"Add integration" is a new button in a food-truck scheduling assistant. Its handler posts a list containing just the newly chosen weather service. After one click, the agent can no longer reach the permit calendar it had been using all morning.

The handler assumed a merge, but Claude Managed Agents (beta) treats a `tools` or `mcp_servers` update as full replacement. Whatever array arrives becomes the session's new value, so entries left out are dropped. The fix is a read-modify-write sequence:

1. `GET` the session to read the current array.
2. Add, edit or remove entries in that array.
3. `POST` the complete array back.

For the truck owner, the posted `mcp_servers` array should hold both the permit calendar and the weather service. The session must be `idle`, with no open workflow run, when the update is sent.